`hook_response` events are the only way a Claude Code `Setup` hook's stdout, stderr, and exit code show up in the output of a `-p` (non-interactive) run. They appear when the launch includes `--output-format stream-json --verbose`. Without those options, a `-p` run's output doesn't include what the `Setup` hook printed or how it exited.

```bash
claude -p --init --output-format stream-json --verbose "your prompt"
```